**Decision guide: is this prompt ready for the text editor tool?**

Claude's text editor tool (`str_replace_based_edit_tool`) lets Claude view and modify text files through commands that your application executes. Before sending a request to fix or change code, ask the following questions.

**Does the prompt name the file or the problem?** If it names neither, rewrite it. Clear context helps Claude pick out the right files and make appropriate changes.

- Weaker: "Can you fix my code?"
- Stronger: "There's a syntax error in my primes.py file that prevents it from running. Can you fix it?"

The stronger wording supplies the file, the kind of defect and its effect.

**Does the work involve several files or directories?** If so, write the path out. Explicit paths are especially useful when more than one file is in play or when files live in different folders.

- Weaker: "Review my helper file"
- Stronger: "Can you check my utils/helpers.py file for any performance issues?"

Here the improved prompt gives both the directory-qualified path and the focus of the review.

**Is the application prepared for a path that doesn't exist?** Whatever the prompt says, the handler needs an answer for a request to view or modify a missing file. It should send back a `tool_result` block, the structure that answers a tool call, marked as an error:

```json
{
  "type": "tool_result",
  "tool_use_id": "toolu_01A09q90qw90lq917835lq9",
  "content": "Error: File not found",
  "is_error": true
}
```

The block goes inside a `user` message, and its `tool_use_id` must match the `id` of the `tool_use` block in which Claude made the request. The first two questions are settled by editing the prompt, while the third is settled in the tool-handling code.